**A diagnosis and a request in the same response**

"Let me fix that for you," writes `claude-opus-5-6` in an example where it has spotted a missing colon in the `get_primes` function. The sentence arrives in a `text` block, and next to it sits a second block spelling out the edit. Nothing is written to the file until the developer's application applies that edit, after which it sends the outcome back. The second block has type `tool_use` and the name `str_replace_based_edit_tool`, the Claude API text editor tool, and the whole response carries `stop_reason: "tool_use"`.